**Q: The sample service is called `hello-mcp`, so I expected `hello-mcp.<domain>` as the URL for my Claude MCP tunnel. Why is it `echo`?**

Because `echo` is the route name in the proxy config, and `hello-mcp` is only the target. The quickstart for MCP tunnels on Claude Platform (research preview) writes `config/mcp-proxy.yaml` from a shell heredoc, which fills in `${TUNNEL_DOMAIN}`:

```bash
cat > config/mcp-proxy.yaml <<EOF
listen_addr: ":8080"
tunnel_domain: ${TUNNEL_DOMAIN}
tls:
  cert_file: /data/tls.crt
  key_file: /data/tls.key
routes:
  echo: http://hello-mcp:9000
EOF
```

Under `routes`, the key `echo` points at the sample server on port 9000, which Claude reaches at `https://echo.<your-tunnel-domain>/mcp`. The other settings give the proxy's listen address (`:8080`), your tunnel domain, and the paths of its TLS certificate and key.